# Design note: using an MCP tool as a gate in Claude Code

**Goal.** An `mcp_tool` hook, which is a Claude Code hook that calls a tool on a configured MCP server, should check a tool call on `PreToolUse` and be able to stop it. This note records how Claude Code treats each outcome.

**Expressing a verdict.** To block an action, or to add context for Claude, the MCP tool returns exactly one text content item whose entire content is a hook JSON output object. Explanatory prose therefore stays out of that item.

**Tool errors.** Returning `isError: true` is not a way to say no. By itself it yields a non-blocking error and execution carries on. Because this hook is meant as a gate, it sets `onFailure` to `"block"`:

```json
{
  "type": "mcp_tool",
  "server": "my_server",
  "tool": "security_scan",
  "onFailure": "block"
}
```

**Oversized answers.** When the answer is too large to read, the hook gives no verdict, and the error says the tool "answered without its text" or "gave no answer that could be read, because a message from the server was too large". The consequence depends on the event. On `PreToolUse`, Claude Code refuses the call being checked. The same error on other events, such as `PostToolUse`, `Stop` or `UserPromptSubmit`, is non-blocking.

**Slow connections.** `PreToolUse` and `Stop` are events where a hook can block or change the result, so Claude Code waits for a server that is still connecting before it calls the tool. The wait lasts at most `MCP_TIMEOUT` and has to fit inside the hook's own `timeout`. Observational events, such as `Notification` or `SessionEnd`, get no such wait.